While drafting a policy for a fresh KMS key, an engineer at a real-estate listings company compares it with the key policy in the setup file from Anthropic. The original grants a permission to Amazon S3 itself. He is tempted to leave it out, since his draft already covers his IAM roles.

That grant has to stay. When an Amazon S3 bucket used as customer-owned storage for Enterprise Frontier Safeguards (in beta on Claude Platform) moves to another key, the new key's policy must let Amazon S3 call `kms:GenerateDataKey`, just as the setup file's key policy does. The permission is there so that S3 Inventory can deliver its daily reports.

This applies to setups whose IAM roles were created with your own tooling. He makes the policy change after letting the roles use the new key and before setting the bucket's default encryption to it.